"Beta Service" is the status of Claude Platform OAuth, the service behind Signing in with Claude and Linked billing. The label marks it as prerelease software, which has practical consequences: endpoints, parameters, and behavior can change while the beta runs, and the service might not be suitable for production use. It is provided under the developer's agreement with Anthropic (the Commercial Terms of Service are one example of such an agreement) and under the Service Specific Terms.